**Which settings can I override per fallback model?**

*I tried copying my whole Claude API request body into a `fallbacks` entry so each model gets its own config. Rejected with a 400.*

An entry is narrower than a request. In server-side fallback (beta `server-side-fallback-2026-07-01`), each entry describes a model to try after a refusal and supports five fields: `model`, `max_tokens`, `output_config`, `speed` and `thinking`.

A field that only the request can set triggers this `invalid_request_error`:

```text
fallbacks.{index}: '{field}' is not a supported field. Supported: model, max_tokens, output_config, speed, thinking.
```

The message identifies the entry by index and names the offending field. Take that field out of the entry.